**Edge case: in Voyage AI's binary quantization, does a value of exactly 0.0 count as a one? And which end of the byte is the high bit?**

It counts as zero. Values less than or equal to zero become a binary zero, and only positive values become a binary one. Each group of eight bits is packed into one 8-bit integer, with the leftmost bit as the most significant.

Suppose eight values quantize to 0, 1, 0, 0, 1, 1, 0, 1, which packs into 01001101. With `output_dtype="ubinary"`, that converts directly to the unsigned integer (`uint8`) 77. With `output_dtype="binary"`, the offset binary method applies, giving the signed integer (`int8`) 77 - 128 = -51. Both types are offered only on Voyage AI models that support them.